**Minimal tag-mode step for `anthropics/claude-code-action@v1`**

`anthropics/claude-code-action@v1` is the reference a GitHub workflow step uses to run Claude Code Action. For tag mode (Interactive Mode), the example in `docs/experimental.md` sets a single input under `with:`, namely `anthropic_api_key`, read from the `ANTHROPIC_API_KEY` secret. No `prompt` is required, since the action responds to @claude mentions.

```yaml
- uses: anthropics/claude-code-action@v1
  with:
    anthropic_api_key: ${{ secrets.ANTHROPIC_API_KEY }}
    # No prompt needed - responds to @claude mentions
```